The inventory-planner skill in Anthropic's small-business plugin sets a 50% threshold for when Claude should stop and inspect the data. If an item's 7-day velocity and 28-day velocity (its units sold per day over each window) disagree by more than 50%, Claude is to look at the underlying orders before making any recommendation. The skill's reason is that one wholesale order of 40 units makes a slow item look like a bestseller for exactly one week, and "ordering into that spike is how a pallet gets bought."